Derek Sessions, CTO of the AI roleplay platform Yoodli, described how high the bar is for AI-powered practice tools. "These tools often get one real chance to make a first impression with a team," he said in Anthropic's case study on the company. He added that when the experience feels artificial or unhelpful, users lose trust quickly and are unlikely to come back.